**`sshHost`, `sshPort`, and `startDirectory` in `sshHostCommands` JSON output**

When the command in a Claude Desktop `sshHostCommands` entry creates a remote machine, it can report the host as one JSON object on standard output. `sshHost` is required and gives the host to connect to. `sshPort` is optional and must be a number.

```json
{"sshHost": "dev@devbox-1234.example.com", "sshPort": 2222}
```

The object can also include `startDirectory`, the folder that Desktop selects on the machine. That value replaces the `startDirectory` set in the `sshHostCommands` entry.